Each quarter, a clinic's practice manager retypes appointment totals from Excel into a PowerPoint deck, rebuilds a chart by hand, and then writes a Word memo from the same numbers.

These chores match what the Claude add-ins for Microsoft 365 do in cross-app mode, where Claude reads from one open app and edits another. Between Excel, PowerPoint, and Word, Claude can pull numbers from an Excel model into a slide or a memo, update a PowerPoint chart with the latest Excel figures, and draft a Word memo from workbook data. It can also populate a spreadsheet from a presentation's content, or summarize a Word document into slides. The manager opens the files, confirms that "Let Claude work across files" is on in each add-in's Settings, and describes the task. A paid Claude plan and a direct Claude account sign-in are required.